The Brevo plugin for Claude lists 21 tools on its Claude marketplace page. Grouped by the prefixes of their names, they cover the account, senders, contacts, attributes, lists, segments, email campaigns, A/B test analytics, SMS campaigns and templates. Examples from the list include `accounts_get_account`, `segments_get_segments`, `sms_campaigns_create_sms_campaign` and `templates_create_smtp_template`.